The Autonomous Coding Agent Demo in Anthropic's claude-quickstarts repository consists of six Python files, a folder of three prompt and specification files, and a requirements file. The script `autonomous_agent_demo.py` is the main entry point, and the other modules cover session logic, client configuration, security, progress tracking and prompt loading.

```
autonomous-coding/
├── autonomous_agent_demo.py  # Main entry point
├── agent.py                  # Agent session logic
├── client.py                 # Claude SDK client configuration
├── security.py               # Bash command allowlist and validation
├── progress.py               # Progress tracking utilities
├── prompts.py                # Prompt loading utilities
├── prompts/
│   ├── app_spec.txt          # Application specification
│   ├── initializer_prompt.md # First session prompt
│   └── coding_prompt.md      # Continuation session prompt
└── requirements.txt          # Python dependencies
```